**Can I label Workspaces with my own metadata? I was going to use keys like `anthropic_team`.**

You can label them, but that particular key is not allowed. Workspaces in the Claude API have a `tags` field for user-defined tags, stored as key-value pairs of strings, and a tag key may not begin with `anthropic`. Something like `team` is fine.

You can supply `tags` in the body of Create Workspace (`POST /v1/organizations/workspaces`), where it is optional, and the returned `BetaWorkspace` object includes the map as well:

```json
{
  "name": "Search Service",
  "tags": {
    "team": "search",
    "stage": "production"
  }
}
```

Because values are strings, write a number such as 3 as `"3"`.